**Pairing session: when does the loop stop? (Claude Managed Agents, TypeScript SDK)**

Two engineers are reading a client built on the `client.beta.sessions.events` calls.

**Ines:** Why is there a word and a colon in front of this `for await`?

```typescript
loop: for await (const event of stream) {
  switch (event.type) {
    case "session.status_terminated":
      break loop;
  }
}
```

**Tomas:** It's a label. We're inside a `switch`, so a bare `break` would leave the `switch` and the loop would wait for another event. Writing `break loop` gets us out of the whole `for await` when a terminal status shows up.

**Ines:** And if the iterator simply runs out, we're finished too?

**Tomas:** No. The SSE stream from a session can throw, or close without any error partway through a turn. We're finished once we have read `session.status_terminated`, or `session.status_idle` whose `stop_reason.type` isn't `requires_action`. In any other case we reopen the stream.

**Ines:** Where does that logic sit?

**Tomas:** In `followSession`, our own function that streams the session's events. It matters more because we use the session tool runner, the SDK helper that executes custom tool calls for us. `runner` is that helper, and `runTools` iterates over it:

```typescript
const stop = new AbortController();
try {
  await Promise.all([runTools(), followSession(stop.signal).finally(() => runner.abort())]);
} finally {
  stop.abort();
}
```

**Ines:** So when `followSession` returns, the runner is aborted on the spot.

**Tomas:** Right. If `followSession` gave up at the first dropped connection, it would take the runner down in the middle of the turn. It has to go on reconnecting until the turn has ended.

**Ines:** What is `stop` for?

**Tomas:** `followSession` hands `stop.signal` to its requests, and the `finally` block calls `stop.abort()` whichever way the `try` block exits.